**Give me the Kubernetes swap as a checklist**

*I'm writing a runbook for restoring self-hosted Claude Managed Agents. The backup is already loaded into a second database. What's the sequence from there?*

The swap takes four steps, in this order:

1. Stop the dispatcher, the component that manages sandboxes, and end the sandbox pods in each environment.
2. Stop the servers.
3. As a database administrator, rename the current database to `<database>_upgraded` and `<database>_restored` to `<database>`.
4. Run `ANALYZE;` on `<database>` as `<role>` to rebuild PostgreSQL's query-planning statistics.

Put a warning in the runbook above step 3: everything has to be stopped before the swap. If it isn't, sessions created since the backup can lose their files before you've had the chance to copy them.